To see how much a Claude API call used the code execution tool, read the `usage` object of the response, which carries the figure along with the token counts. Here is an example of that part of a response in JSON:

```json
"usage": {"input_tokens": 105, "output_tokens": 239, "server_tool_use": {"code_execution_requests": 1}}
```

The value 1 is the code execution usage. Its path runs from `usage` to `server_tool_use` to the field named `code_execution_requests`.